**Where the Anthropic TypeScript SDK runs**

The Anthropic TypeScript SDK is the library for calling the Claude API from TypeScript or JavaScript code. It ships as the npm package `@anthropic-ai/sdk`:

```bash
npm install @anthropic-ai/sdk
```

Projects written in TypeScript need compiler version 5.0 or later.

Six runtimes are on the supported list, four of them with a minimum version:

| Runtime | Requirement |
|---|---|
| Node.js | 20 LTS or later, non-EOL (end-of-life) versions |
| Deno | v1.28.0 or higher |
| Bun | 1.0 or later |
| Nitro | v2.6 or greater |
| Cloudflare Workers | Supported |
| Vercel Edge Runtime | Supported |

The Node.js entry carries two conditions. The release must be 20 LTS or newer, and it must not have reached end of life.

Testing has its own rule. Jest is supported from version 28 onward, but only with the `"node"` test environment. The `"jsdom"` environment is not supported at this time, so a suite that exercises SDK code belongs under `"node"`.

Client-side targets are treated differently from the runtimes in the table. Web browsers appear among the SDK's runtimes, but browser use is disabled by default so that your API credentials are not exposed. React Native is a separate case: it is not supported at this time. A team whose code targets React Native or jsdom is outside the supported set, while a team whose code targets a browser is meeting a default that is switched off on purpose.